Speeches drafted in a wedding-planning app appear word by word, but the longest ones are cut off after exactly half a minute even though text was still arriving. The cause turns up in the client setup, written months earlier:

```java
AnthropicClient client = AnthropicOkHttpClient.builder()
    .fromEnv()
    .timeout(Duration.ofSeconds(30))
    .build();
```

In the Anthropic Java SDK, a `timeout` given as a plain duration covers the whole request, and streams are included. A stream, which delivers Claude's reply incrementally, is ended once it runs longer than that duration, however active it is.

The developer can raise the duration to fit the longest speech. If the real concern is a stalled stream, a different limit handles it: a started stream fails after 5 minutes without data, adjustable by passing `Timeout.builder().read(Duration.ofMinutes(15)).build()` as the streaming request's `timeout`.